**`ANTHROPIC_IDENTITY_TOKEN_FILE` and its companion variables in a Kubernetes pod**

`ANTHROPIC_IDENTITY_TOKEN_FILE` tells the Anthropic SDK where a Kubernetes pod's projected service account token is mounted. It is one of five environment variables that the pod spec sets for Workload Identity Federation (WIF), in which the pod exchanges its cluster-signed JWT for a Claude API access token. The other four identify the federation rule, organization, Anthropic service account and workspace.

```yaml
env:
  - name: ANTHROPIC_IDENTITY_TOKEN_FILE
    value: /var/run/secrets/anthropic.com/token
  - name: ANTHROPIC_FEDERATION_RULE_ID
    value: fdrl_...
  - name: ANTHROPIC_ORGANIZATION_ID
    value: 00000000-0000-0000-0000-000000000000
  - name: ANTHROPIC_SERVICE_ACCOUNT_ID
    value: svac_...
  - name: ANTHROPIC_WORKSPACE_ID  # required when the rule covers multiple workspaces
    value: wrkspc_...
```